A data engineer runs Claude Code through her company's Bedrock setup. She wants to publish a status page for a pipeline overhaul and wonders whether her session can do it.

It cannot, because the project-artifact plugin depends on Claude Code's built-in `Artifact` tool, the tool that publishes pages to claude.ai. That tool requires a claude.ai login. Sessions running on an API key, Bedrock or Vertex don't have it. To publish, she needs a Claude Code session signed in with a claude.ai account. Her plan matters as well: according to the plugin's README, Claude Code Artifacts are available in beta on Team and Enterprise plans, so she should check which plan her account is on.